The founder of a learning app sells to school districts and also offers a version aimed at young children. He asks his product counsel which US federal rules a privacy check will raise.

Two overlay questions in the use-case-triage skill, from the privacy-legal plugin of Anthropic's claude-for-legal repository, are relevant. According to the skill, FERPA covers education records held by a school or by a service provider acting for a school, with consent requirements for disclosure and directory-information carve-outs. COPPA covers data from children under 13 collected by an operator of an online service that is directed to children or has actual knowledge. The skill lists COPPA's elements as parental consent, notice, deletion rights, and strict limits on retention and sharing.

A yes to either question means Claude is to research and cite the specific provision before continuing.